**A script cannot write hook files in a second folder**

Lena works across two folders: the project she launched Claude Code in and a shared tooling folder she added to the session. A setup script running in the sandbox tried to write a hook under the tooling folder's `.claude` directory, and the write was refused.

That refusal is intended. Claude Code 2.1.325 (November 13, 2026) changed the sandbox to refuse sandboxed writes to `.claude` settings, skills, agents, commands and hooks in added directories, matching what it does in the launch folder. A sandboxed command is therefore the wrong route for changing those files in either place.

Git can run into protected files too. The same release added a note for Claude when a sandboxed `git checkout`, `git stash` or autostash pull cannot update protected files such as those in `.claude`.